**Slack channels that include guests**

When a Slack channel has a guest in it, Claude is blocked there by default. Guests are people outside the organization, and having Claude in their channel would place them in front of the access that Claude holds for that channel. Putting Claude before new people is new reach, which is a matter for the organization's risk owner. The block is the default behavior of Claude Tag, the Slack beta on Team and Enterprise plans.